**Getting Claude's next reply to a question or a conversation**

An application may have one standalone question for Claude, or it may have a conversation already several turns long. In both cases the input is an ordered, structured set of messages with text and/or image content, and the output is the message that comes next. Multi-turn use is stateless, so prior turns travel with the request. The Claude API provides this through the Messages API, whose Create a Message operation is called with `POST /v1/messages`.